A data engineer named Tomás maintains his company's plugin catalog for Claude Code. He added its name to his own `~/.claude/settings.json`, hoping to see its plugins recommended while he works. He still sees tips for Anthropic's plugins, but nothing from his catalog.

The key he needs, `pluginSuggestionMarketplaces`, is managed-only. It belongs in the settings an organization deploys, not in user, project or local files, so his administrator has to set it. Its value is an array of marketplace names, as in this `managed-settings.json`:

```json
{
  "pluginSuggestionMarketplaces": ["acme-corp-plugins"]
}
```

The key is unset by default, and then no marketplace-declared suggestions surface. The tips Tomás saw are built-in tips for Anthropic's plugins, which can appear with any value of this key. His marketplace must also be registered on the machine, with its source declared in the same managed settings.